**Where can I check how much Claude usage I have left, and when it comes back?**

Open Settings > Usage, at claude.ai/settings/usage. Under Current session you'll find how much of the five-hour limit you've used and the time remaining in that period. The five-hour limit is the session limit on paid Claude plans, which starts with your first message and resets in full five hours later; verified Ultra accounts don't have it. The same Usage page also displays your next weekly reset time, the fixed time assigned to your account at which weekly limits renew.